**I've seen subagents set up as Markdown files under `.claude/agents/`. Do I have to ship those files with my Claude Agent SDK application?**

You don't. Subagents, the specialist agents that an orchestrator delegates to, can be defined in two ways. Files matching `.claude/agents/*.md` are the filesystem-based path, used for interactive work in Claude Code CLI workflows. The other way is programmatic: in Python, you build `AgentDefinition` objects and pass them through the `agents=` parameter of `ClaudeAgentOptions`.

```python
approver = AgentDefinition(
    description="Approves expenses under policy limits.",
    prompt="You approve expense submissions that are within policy.",
    tools=["mcp__expense__check_policy"],
)
options = ClaudeAgentOptions(agents={"approver": approver})
```

For an SDK application that ships as code, `agents=` is the natural fit because it has no filesystem dependency.